To pull one up-to-date picture of a brand out of pitch decks, email templates, style guides, design systems and transcripts, a Claude Cowork user needs a search across platforms like Slack, Gong, Google Drive, Confluence and Notion. Tribe AI's README says the result reflects how a company's best people really communicate, "not just how a style guide from three years ago says you should." The Brand Voice plugin runs this search with `/brand-voice:discover-brand`, optionally followed by a company name, as in `/brand-voice:discover-brand Acme Corp`.